A result-less `server_tool_use` block, seen in a Claude API response with `stop_reason: "tool_use"`, indicates a server tool call that has not run yet. It occurs when Claude calls a server tool (run by Anthropic) and a client tool (run by the application) in the same group of parallel tool calls. The application executes the client tool and returns its `tool_result`. Only after that does the API run the waiting server tool. The application never builds a `tool_result` for the server tool.